Removing internal comments before a draft reaches the counterparty, giving an execution copy its last formatting check, and retrieving fallback language from approved playbooks are routine legal chores that Claude can do in Microsoft Word. The same feature covers drafting, redlining and comparing clauses one by one against a team's playbooks, with each change tracked and its reasoning explained. Anthropic's name for the feature is Claude skills, meaning reusable instructions that capture a legal team's playbooks and standards.